Someone working in Next.js, React or Expo who wants authentication examples that fit their framework can request them with a natural language prompt in Claude. The Claude marketplace plugin that advertises this capability is Clerk. Its listing promises framework-specific examples for those three frameworks and indicates that others are covered too, though it does not name them.